**Letting Claude choose versus running a skill on demand**

Sometimes a developer wants Claude to decide when a packaged capability applies, and sometimes the developer wants it to run right now. The Claude Agent SDK supports both for a skill, which is usable as soon as its `SKILL.md` file is on disk in a directory the session loads. A request such as "Check this project for security issues" can lead Claude to a skill described as "Run a security vulnerability scan", because the two match. For explicit control, send a slash followed by the skill's name as the prompt: the `/<name>` form, called direct dispatch.